The advancement process in SEP-2148, the Model Context Protocol (MCP) Contributor Ladder created on 2026-01-15, runs in four steps:

1. **Nomination**: the nominee or a sponsor opens an issue with the nomination template, linking contributions that demonstrate the requirements and sponsor confirmations.
2. **Community Review**: the community has a 7-day period to give input.
3. **Decision**: the approving authority for the role reviews the nomination and decides.
4. **Onboarding**: the new role-holder gets the appropriate access and onboarding.